**claude.ai connectors in project cloud threads**

Connectors on your claude.ai account are available to cloud threads, the worker sessions that a Claude Code project (public beta) runs in the cloud. There is one condition: a thread gets only the connectors that the network access of its cloud environment allows. If the project's work depends on an MCP server, open claude.ai/customize/connectors before creating the project and check that the server shows as connected there.